A competitor-monitoring product wants Claude to look at screenshots of web pages. The team has found a free third-party screenshot server and plans to scan each picture in its own code before Claude sees it.

That plan doesn't work with the MCP connector, the beta Messages API feature that calls remote Model Context Protocol (MCP) servers directly. When images are turned on with the `mcp-client-2026-11-21` header, a picture returned by a server goes to Claude first, and the application gets no chance to inspect it beforehand. A picture can also hold words written to steer Claude. This is indirect prompt injection: instructions planted in content that a tool returns.

Since filtering can't come first, the control lies in choosing servers. The team should list in `mcp_servers` only servers that it trusts, and decide whether the screenshot server qualifies before connecting it.